**Q: I manage partner relationships and someone mentioned a Claude plugin that works with EULER. What is it, and what would it actually do for me?**

That is most likely EULER for Partner Managers, a plugin listed in the Claude marketplace. It is a set of skills for partner-relationship managers, built for customer-admin scope. The skills orchestrate the EULER MCP, calling EULER MCP tools to produce four kinds of deliverable: a Quarterly Business Review (QBR) for a partner, briefings to read before a partner meeting, a pulse of the whole partner portfolio, and a triage of pending approvals. The marketplace listing offers an "Add to Claude" button for adding it.